`SentimentTracker` is a class in the Zoom plugin's AI Integration guide (Anthropic's knowledge-work-plugins repository) that follows meeting sentiment over time. It passes each transcript segment to `analyzeSentiment`, which asks OpenAI's `gpt-4`, with `response_format: { type: 'json_object' }`, for sentiment (positive, negative or neutral), confidence (0-1) and emotions. Results enter a timestamped history, and a negative result with confidence above 0.8 emits a `negative_sentiment` alert.

```javascript
async process(transcript) {
  const sentiment = await analyzeSentiment(transcript);
  this.history.push({
    timestamp: Date.now(),
    text: transcript,
    ...sentiment
  });
  
  // Alert on negative sentiment
  if (sentiment.sentiment === 'negative' && sentiment.confidence > 0.8) {
    this.emit('alert', { type: 'negative_sentiment', data: sentiment });
  }
}
```